`sshHostProgramsPreinstalled` moves Claude Desktop's remote server and Claude Code to a root-owned folder on a Linux SSH host, but the SSH user's home directory must still be writable. The home directory holds the remote server's socket, token, and log, the files that users upload, and synced plugins with their programs. A `noexec` mount or an allowlist can stop those plugins' programs from running.